**Q: Where do I get the API key for my own MCP server? I want to use one to keep outsiders away from it when we connect it to Claude.**

You create it yourself. An API key for an MCP server is a long password that you generate once. Python's `secrets.token_urlsafe()` function is one way to make it:

```python
import secrets

print(secrets.token_urlsafe())
```

Store the key where your MCP server can read it. Whoever sets up the server in the Claude app or Claude Code then enters that same key, and Claude sends it with every request for your server to check. On Team and Enterprise plans, an Owner enters one key in the Claude app that all members share, so the key can't identify a person.